"You've reached your rate limit, please try again later." A developer who sees these words while coding in Xcode 26 has hit one of two Claude usage limits, either the five-hour one or the weekly one. The wording alone does not reveal which. It is the notice that Claude in Xcode users get at either limit, and chats with Claude on other platforms contribute to reaching it.